An A/B test at a used-bookshop aggregator sends the same web-browsing request to Claude Sonnet 5 and Claude Opus 5. The Claude Sonnet 5 request reports slightly more input tokens, and the developer starts hunting for a stray line in her prompt template.

One known difference lies in the browser use tool itself. Declaring `browser_toolset_20260801` with its default members carries an overhead that covers the member tool definitions and the tool use system prompt. On Claude Sonnet 5 that overhead is about 6,670 input tokens per request. On the other supported models, including Claude Opus 5, Claude Sonnet 5.5 and Claude Haiku 5.5, it is about 6,610.

A gap of roughly 60 tokens is thus expected from the toolset alone. Both figures are approximate and assume default members, so she should compare the `usage` field of each response for exact counts.